**The five phases of `complete-review.md`**

`complete-review.md`, an example Claude Code plugin command in the plugin-dev plugin's command-development skill (anthropics/claude-plugins-official), runs in five phases. Phase 1 is automated analysis by a plugin script, run with the inline bash syntax. Phase 2 launches the code-quality-reviewer agent for a deep review, and phase 3 checks standards with the coding-standards skill. Phase 4 generates a report from a template, and phase 5 gives recommendations. `${CLAUDE_PLUGIN_ROOT}` supplies a portable path to the plugin's files, and `$1` is the first argument.

```markdown
Run plugin analyzer: !`node ${CLAUDE_PLUGIN_ROOT}/scripts/analyze.js $1`

Template: @${CLAUDE_PLUGIN_ROOT}/templates/review-report.md
```